**How do I turn on todo tracking for a model that doesn't have it?**

*New to the Agent SDK. My model isn't emitting `TaskCreate` calls. How do I enable them?*

Models other than Claude Opus 4.7, Claude Sonnet 4.6, Claude Haiku 4.5 and earlier ones need an opt-in. The Claude Agent SDK gives you three routes, and any one is enough:

1. Put one of the task-tracking tool names in `allowedTools` (TypeScript) or `allowed_tools` (Python).
2. Include the tools in the `tools` option.
3. Add `CLAUDE_CODE_ENABLE_TODO_TOOLS=1` to the `env` option.

Take care with the second route: `tools` limits the session to exactly the built-in tools it names, so every other built-in tool your agent uses has to be listed as well. The third route in Python looks like this:

```python
options = ClaudeAgentOptions(env={"CLAUDE_CODE_ENABLE_TODO_TOOLS": "1"})
```